**One role, three jobs, no reads**

Writing transcripts, purging them and probing the setup are three separate jobs handled by a single IAM role in a customer's Enterprise Frontier Safeguards (EFS) Amazon S3 bucket. The Terraform setup file never allows that transcripts role `s3:GetObject`. Each job depends on the session's `aws:SourceIdentity` value. A probe under `transcripts/test-setup/*` is written, listed and removed as `anthropic-efs-transcripts-check`. Version listing and permanent deletion across `transcripts/*` need `anthropic-efs-transcripts-removal`, and ordinary writes to that prefix need `anthropic-efs-transcripts`.